**Two kinds of Claude API key that used to look alike**

Listing API keys through the Admin API on `2023-06-01` gave a `null` `workspace_id` in two cases: a key belonging to the default workspace, and a key covering the organization. From version `2026-10-21` the cases separate. The default-workspace key shows its workspace's actual ID, while the organization key shows `{"type": "organization"}` with no workspace ID at all. Both values appear in the key's `scope` field, the ID at `scope.workspace_id`.